**Decision guide: Claude's memory, a folder of files, or both**

To keep context from one Claude chat to the next, you can let Claude decide what is worth keeping, through its memory, or you can manage the context yourself in a folder of files that Claude can open. You can also combine the two.

**Choose memory if low effort matters most.** When memory is turned on, it fills in as you work and asks nothing of you to build it. The cost is oversight: since Claude selects the contents, you have to read them occasionally.

**Choose a folder of files if control or portability matters most.** The folder contains exactly what you place in it. You can share it, and you can take it to another tool. The cost is upkeep, because keeping the files current is your job.

**Choose both if your context is of two kinds.** Memory can cover how you like to work, while files hold the details of each project.

| Option | Benefit | Your ongoing job |
|---|---|---|
| Memory | No effort; fills in as you work | Read it from time to time |
| Folder of files | Exact contents; shareable; portable | Keep it up to date |
| Both | Memory for working style, files for project details | Both jobs |

None of the three options is the right answer for everyone, and the choice isn't permanent. You can start with one arrangement and change your mind later.